**Q: CLIA compliance isn't required for our lab tests, so I can leave it out of a protocol built on the clinical-trial-protocol skill's FDA template, correct?**

No. Section 8.1 of that template in anthropics/healthcare says compliance with the Clinical Laboratory Improvement Amendments (CLIA) of 1988 should be addressed, and where it is not required, a brief discussion should explain why. The laboratory instructions ask for two more things. One is methods that allow appropriate longitudinal and cross-sectional comparison, for example a consistent laboratory method throughout the study or a single central laboratory for multi-site studies. The other is a statement of whether any tests to be used, such as diagnostics, are being developed concurrently or are commercially available.